A maintenance planner sorts yesterday's stoppages by length to decide where to send people, and he asks where an outage that has not finished yet would land on that list. In Anthropic's claude-for-manufacturing plugin, the downtime record contract settles it for the `daily-production-report` skill. When a record has both `ended_at` and `duration_minutes` set to null, the machine is still down. The report degrades for that record: it lists the stoppage under exceptions as ongoing, leaves it out of the minutes ranking, and says that it was excluded. Null is used instead of zero because a zero would rank a live outage last in a log sorted by minutes. The planner finds the outage under exceptions, with the exclusion stated.